The IVR tag of the Zoom Phone API holds two operations, and both use one path keyed by the auto receptionist's ID. According to the endpoint inventory in the Zoom plugin of Anthropic's knowledge-work-plugins repository, GET retrieves an auto receptionist's IVR under the operation ID `getAutoReceptionistIVR`, and PATCH updates that IVR under `updateAutoReceptionistIVR`.

```
GET   /phone/auto_receptionists/{autoReceptionistId}/ivr
PATCH /phone/auto_receptionists/{autoReceptionistId}/ivr
```